**OpenSSL left me with `egress-ca.crt` and `egress-ca.key`. Where do they go, and can both sit in our ops folder afterward? This is the Kubernetes egress gateway for self-hosted Claude Managed Agents.**

Load them into the cluster with two commands. The `cma` namespace gets a TLS secret with both files, and `cma-server` gets a ConfigMap with the certificate alone:

```bash
kubectl -n cma create secret tls cma-egress-ca --cert=egress-ca.crt --key=egress-ca.key
kubectl -n cma-server create configmap cma-egress-ca --from-file=ca.crt=egress-ca.crt
```

After that, delete `egress-ca.key` rather than filing it away. It is the private key of the gateway's certificate authority, and anyone who holds it can impersonate any website to your sandboxes. The P-384 certificate in `egress-ca.crt` is valid for 825 days, so note the date by which you need to renew it.